Claude Cowork shortens the distance between "I need to do this" and "it's done," says Anthropic's Claude Cowork product guide. The guide states that the effect applies especially to recurring work, and it gives four examples: weekly updates, meeting prep, catch-ups and triage. It characterizes this as work that never quite justifies its own tool.